**For prompt caching in a Claude Message Batch, is it enough to mark the shared document in the first request and let the rest benefit?**

Mark it in all of them. To get the best chance of cache hits in the Message Batches API, every Message request in the batch should carry identical `cache_control` blocks, the markers that flag content for caching. Batch requests are handled independently and concurrently.

Also design the requests so that they have as much cached content in common as possible. If each request asks a different question about one novel, for example, give them all the same `system` blocks, with `"cache_control": {"type": "ephemeral"}` on the book's text, and put the differing question in the user message. Hits remain best-effort even then.